"not checked against shop load" is the caveat that accompanies a stated lead time on a make-to-order quote when the plant's planning export is missing. The planning export is where shop load comes from, so without it the promised date has not been tested against the work the shop is carrying. The caveat must be explicit, as required by quote-build, the quoting skill in Anthropic's Claude for Manufacturing plugin.